**My users ask for all sorts of things, and honestly I can't list them in advance. One wants research, the next wants files reorganized, and tomorrow it'll be something else. Would a Claude agent cope with that better than a fixed pipeline?**

That variety is where agents have the advantage. In an agent, Claude receives a set of basic tools and plans how to use them. Because it can combine those tools in unexpected ways, it can complete a wide variety of tasks, which makes task completion far more flexible than in a workflow. The user experience is more flexible too.

Your fixed pipeline is a workflow, a predefined series of calls dedicated to specific types of tasks. Weigh the cost before switching: agents have a lower successful task completion rate than workflows and are more challenging to test.